**Anthropic API and LLM gateway as 3P providers**

Claude Desktop on third-party (3P) routes model inference through a provider you configure, which can be the Anthropic API directly or an LLM gateway that your organization operates. With the Anthropic API, Anthropic processes conversation data under your Anthropic agreement. A gateway has no fixed answer, because data handling depends on the upstream provider to which the gateway routes each request.